**Why an open session still has a Bundle's old instructions**

A session that began before a Claude Tag Bundle's instructions were edited continues with the earlier wording, and this is expected. Edited instructions are picked up by sessions that begin afterward, so a new session is where the change first appears. The timing rule applies to the `instructions` field of Update Bundle, the Claude API's beta endpoint for editing a Bundle, the named set of access Claude has in a Slack channel or workspace.